`UpdateVault`, an AWS IAM action under `aws-external-anthropic` on Claude Platform on AWS, covers every write to an individual vault credential:

```text
POST   /v1/vaults/{id}/credentials
POST   /v1/vaults/{id}/credentials/{id}
POST   /v1/vaults/{id}/credentials/{id}/archive
DELETE /v1/vaults/{id}/credentials/{id}
```

These routes create, update, archive, and delete a credential. Because they map to `UpdateVault`, a policy denying `Create*`, `Delete*`, or `Archive*` does not prevent credentials from being created, deleted, or archived. Blocking all write routes under `/v1/vaults` means denying `CreateVault`, `UpdateVault`, `ArchiveVault`, and `DeleteVault`.